Claude Code's `availableModels` setting is an allowlist that administrators use to restrict which models users can select. Every Claude Code surface enforces the allowlist it receives. It can arrive in two ways: as server-managed settings from the admin console, or through MDM or managed settings files. The two mechanisms reach different sets of surfaces, but both are enforced in the CLI and IDE, in Desktop local sessions, and in Agent SDK and non-interactive sessions. This list allows the Sonnet and Haiku families:

```json
{
  "availableModels": ["sonnet", "haiku"]
}
```